Showing only certain rows of a table, such as "top 10 by revenue" or "overdue," takes a short typed description in the "Filter" option of Claude Sheets, which you reach by right-clicking a cell in that table. Ordering rows by more than one column uses "Custom sort," found in the sort menu after right-clicking a cell. You choose whether either view is for yourself or for everyone using the sheet. Claude Sheets is Claude's built-in spreadsheet, in beta on Pro, Max, Ultra, Team, and Enterprise plans.